A conditional workflow is the pattern that the skill-creator skill's workflow patterns reference, in Anthropic's anthropics/financial-services GitHub repository, advises for tasks with branching logic. Its instruction to the skill author is to "guide Claude through decision points", meaning the places where the task can go down one path or another. The reference file, `workflows.md`, presents it next to the sequential workflow, which it recommends for complex tasks that break into ordered steps.